**Do I need to look at Claude Enterprise spend caps if nobody's complaining? I normally only touch them when a request comes in.**

Yes, review them on a regular cadence, and look in both directions. Check which members and groups are reaching their caps, and also which are underutilizing theirs. Doing so in Claude Enterprise has two payoffs: you can pre-empt increase requests instead of reacting to each one, and you can make adjustments that balance spend better across the organization. A group using little of its allowance has no reason to file a request, so a scheduled review is how you notice it. The analytics dashboard is the surface meant for this regular review.